A treasurer preparing a board update wants to know how much sits in each of the company's wallets. In TRES Finance, the Wallet Balances report is one of the ASSETS reports, which are triggered through the `organizationBalance` GraphQL query. The `tres-report-create` skill in the TRES Finance plugin for Claude Code gives their `exportFormat` values:

- Asset Balances: RAW_BALANCES
- Asset Balances V2: RAW_BALANCES_V2
- Asset Balances - Archives: ARCHIVED_BALANCES
- Balance Trends: BALANCE_TRENDS
- Wallet Balances: INTERNAL_ACCOUNTS_BALANCES
- Cost Basis Stack Per Asset: COST_BASIS_STACK_PER_ASSET
- Asset Fiat Values: DAILY_ASSET_PRICING
- Revaluation Report: REEVALUATION

The treasurer's export uses INTERNAL_ACCOUNTS_BALANCES. The Revaluation Report's value is spelled REEVALUATION, with a double E. Asset Balances - Archives needs special handling: it requires an existing commit snapshot for the target date and stays pending if none exists, so the skill prefers HISTORICAL_BALANCE for arbitrary dates.